For a coding bootcamp's workshop on multi-agent apps, an instructor is building a demo project with a one-page fact sheet on each feature it uses. One cell is blank: whether the per-agent histories have a HIPAA status of their own, separate from the agent product around them.

They don't. Claude Managed Agents is not eligible for HIPAA, and this applies to all Managed Agents sub-features. Session threads, in which each agent of a multiagent session works, are one of those sub-features, so their entry reads "Not eligible" as well. The applicable endpoints are `/v1/agents`, `/v1/sessions` and `/v1/environments`.

The neighboring cells can be filled in too. Session threads are in beta on every model and require the header `managed-agents-2026-04-01`. Zero data retention (ZDR) is also "Not eligible", except for self-hosted Managed Agents under Legacy ZDR, an exception that concerns ZDR alone.